**Q: My inbox is a mess and a colleague mentioned Superhuman Mail on the Claude marketplace. What does it actually offer for keeping up with email?**

The Claude marketplace listing for Superhuman Mail names three features meant to help you stay on top of email: Auto Labels, Auto Drafts and Auto Archive.

Each one handles a different part of the job. Auto Labels separates messages that need a reply from those that are FYI. Auto Drafts writes replies in your own voice so that you can respond faster. Auto Archive moves low-priority emails out of your inbox without deleting them. The listing presents Superhuman Mail as an email and calendar assistant for Gmail and Outlook.